# `run` and `events FILE` side by side

`axt-verify`, Anthropic's verifier for the Access Transparency transparency log (beta, Compliance API), checks events through two commands.

| | `run` | `events FILE` |
|---|---|---|
| Input | Recent Activity Feed events | Events you already hold |
| State file | Used | Not touched |
| Index beyond the latest checkpoint | Recorded as pending; exit `1` if still pending 24 hours after first seen | Waits up to a minute, then exit `3` |

**Events ahead of the checkpoint.** An event can be served moments before a checkpoint, the signed commitment to the log, covers its position. Its inclusion proof then returns `404`, and a short retry normally succeeds. A proof still missing a day later should be escalated. `events FILE` draws a line here: `3` applies when no published checkpoint covered the index within the wait, while an index already covered when the check started, with no proof served in time, gives `1`.

**Changes over time.** `run` compares events in its window with what earlier runs recorded, and exits `1` on different leaf bytes, a different index, or a lost index. `events FILE` proves that your copies remain committed under the current checkpoint, but it does not re-read the feed. Keep exports, and compare a later re-export of the same range against them.

**Shared checks.** The same activity `id` at two indices, or twice at one index with different content, fails with `1` within one run or one file. So does a proof returned for a `leaf_index` that was not requested.

**Before the log exists.** Every endpoint returns `404`, and the exit status is `3`, until the organization's first Access Transparency event. Escalate if that continues more than a few days after the feed first shows one, with or without `transparency_log_leaf_index`.